So that a model keeps its reasoning, a self-hosted Claude Managed Agents server can return the model's earlier thinking with each call. The related request parts are a field, `thinking.block_binding`, and a beta, `thinking-binding-controls-2026-08-01`. With the `anthropic` and `bedrock` providers, the server sends both by default. A `gateway` provider that uses `format: anthropic-messages` can receive them too, but they are off there until you enable them. No other provider configuration supports the switch, which is `inference.thinking_binding`, or `CMA_INFERENCE__THINKING_BINDING` as an environment variable.